`code_execution_result` is the response type returned by `code_execution_20250522`, the legacy Python-only version of Claude's code execution tool. Current versions of the tool (`code_execution_20250825` or later) use different names in Claude API responses: `bash_code_execution_result` carries the result of a Bash command, and the `text_editor_code_execution_*_result` types carry the results of file operations.